**We're a React shop. I assumed Zoom has no official React library for its web Video SDK and we'd have to wrap everything ourselves. True?**

That assumption is mistaken. `@zoom/videosdk-react` is the official React library for the Zoom Video SDK for Web. The video-sdk/web skill in the partner-built Zoom plugin (anthropics/knowledge-work-plugins) covers it in its React Hooks example, `examples/react-hooks.md`, and lists the hooks `useSession`, `useSessionUsers`, `useVideoState` and `useAudioState`. For teams on other frameworks, the skill has a separate Framework Integrations example, `examples/framework-integrations.md`, with Next.js and Vue/Nuxt patterns. The React SDK's repository on GitHub is zoom/videosdk-react.